One sluggish call to a shipment-tracking function is enough to kill a freight audit covering thousands of deliveries: the Python client sends its late answer, gets an exception and stops reading. In a Claude Managed Agents (beta) session with dynamic workflows, each agent works in its own thread, and the server can refuse a `user.custom_tool_result` with a 400 when it arrives after the thread that made the call was archived.

Wrap the send, log the message and keep reading the stream:

```python
try:
    client.beta.sessions.events.send(
        session.id,
        events=[{
            "type": "user.custom_tool_result",
            "custom_tool_use_id": event.id,
            "content": [{"type": "text", "text": result}],
        }],
    )
except anthropic.BadRequestError as error:
    print(f"Answer to {event.name} refused: {error.message}")
```

`event` is the `agent.custom_tool_use` call and `result` is the tool's text. The loop goes on tracking the open workflow runs afterwards.